A site that demands a client certificate can fail to load in Claude Desktop's built-in browser or preview panes after the update to v5.11492.0, released on 2026-11-12. In third-party (3P) deployments this happens when `builtinBrowserEnabled` is on, because that release made a breaking change: unlisted sites no longer got a certificate. Connections to gateways and connectors kept working as before. To make the site load again, add it to `builtinBrowserClientCertificateHosts`.